`compatibility` is the block in an MCPB manifest, the `manifest.json` of a bundled local MCP server, that declares a Claude Desktop version range and the supported platforms. In the example from the build-mcpb skill of Anthropic's mcp-server-dev plugin, the range is 1.0.0 or later and three platforms are listed.

```json
"compatibility": {
  "claude_desktop": ">=1.0.0",
  "platforms": ["darwin", "win32", "linux"]
}
```